**How do I turn on US-only inference, and do I have to do it person by person?**

It's a single switch. Find **US-only inference** and turn on the toggle. The setting applies to your entire Claude Enterprise organization, keeping everyone's inference (the model processing behind Claude's responses) on servers in the United States.

The change should take effect instantly, though some delay is possible depending on which Claude app someone is using. You need a usage-based Enterprise plan, and you must be a Primary Owner, an Owner, or hold a custom role with the Privacy permission set to "Can manage". Expect a higher cost once it's on: Claude Opus 4.6, Claude Sonnet 4.6, and later models are billed at 1.1x standard API rates.